An engineering director, Beatriz, funds a long language port and has two worries. Status updates could be reassuring paragraphs with no figures, and the project could keep rolling forward even when stopping would be wiser.

Two constant behaviors in the `code-migration` skill from Anthropic's Claude Code Migration Kit address these. First, the skill tells Claude to report progress as burndown numbers, not prose, taken from the status command of the kit's queue script, `scripts/queue_runner.mjs`:

```
queue_runner.mjs status
```

Second, "Don't migrate" and "stop here" are valid recommendations at every gate. A gate is a sign-off point that ends a workflow, and the human kicks off each phase. Beatriz can therefore receive a recommendation to halt at the feasibility report, after the stress test or at any later gate.